Not everything under `transcripts/` in an Amazon S3 Case bucket relates to a Safety Case, the investigation request in Enterprise Frontier Safeguards (beta): outside `transcripts/flagged/`, it can hold requests that don't lead to one. Alert triagers also shouldn't see prompts and responses, so Anthropic recommends granting access prefix by prefix. Readers get `s3:GetObject` on their prefix and `kms:Decrypt` on the key. Reviewers who respond add `kms:GenerateDataKey` on the key and `s3:PutObject` on `review-responses/*`. Each reader's `s3:ListBucket` permission on the bucket is narrowed by an `s3:prefix` condition.